`x-stainless-helper` is a comma-joined list header in the Claude SDKs, and its values must not be renamed. The CLAUDE.md file of the anthropics/anthropic-sdk-typescript repository gives contributors two reasons for the rule. The values are shared with the other Claude SDKs, so they do not belong to the TypeScript SDK alone, and telemetry matches on them.